**Review and submit step of the developer portal**

Review and submit is the last of ten steps in the Claude Connectors Directory developer portal at claude.ai/directory/manage. It shows everything the connector author has entered, for a final check before submitting. Any quality warnings, such as very short answers, appear here, and they are shared with the review team alongside the submission.